**Why a finished session's state carries over to the next one**

Container restarts leave the EFS directory `/app/workspace/agent-runtime` intact, and `git pull` leaves untracked files in place. Together these let a completion signal from one session of the long-horizon coding agent demo survive into the following session. The signal is `desired_state: "pause"`, written by `claude_code.py` on normal completion. As LEARNINGS.md in the archived anthropics/riv2025-long-horizon-coding-agent-demo repository explains, the file holding it on EFS is `generated-app/agent_state.json`.